Marcus maintains a real estate agency's virtual tour page. Buyers who try to join a video tour are turned away with a message that the signed token sent with the join request is no good, and he wants a list of things to rule out.

This is "Signature is invalid" (Error 3712) in the Zoom Meeting SDK for Web. The troubleshooting guide in the Zoom plugin for Claude lists four causes:

- **Wrong SDK Secret.** Verify it in Zoom Marketplace > App > App Credentials.
- **Expired signature.** The default expiration is 2 hours, so check it and regenerate the signature if needed.
- **Missing appKey prefix.** This applies to v5.0.0 and later, where the format is `"appKey:sdkKey.eyJhbGc..."`.
- **Wrong algorithm.** The signature must use HS256.

Marcus compares the secret first, then checks the signature's age, its prefix and its algorithm.